`waypoints/intervention_metadata.json` is an input to Step 2 (Protocol Foundation) of the clinical-trial-protocol skill in the anthropics/healthcare repository. In that step's list of output files it appears under the heading "NOT updated yet", with the remark that it "will be updated after Step 4 completes". The files that Step 2 lists as created are `waypoints/02_protocol_foundation.md` and `waypoints/02_protocol_metadata.json`.